A contractor maintains a nightly job that pulls Claude spending estimates. When it fails, the log says only "request failed: 400", and he has nothing useful to pass along when he asks for help.

The Claude for Government Analytics API (beta) explains its failures in the response body. An error response is JSON, with an `error` object that has a `message`. That object can also have a `code` and a `request_id`, and the `request_id` is what to give the Anthropic representative.

He updates the job to parse the body and log the status, `message`, `code` and `request_id`, allowing for the last two to be absent. The detail matters because one status covers several problems. A 400 might be `beta_header_required`, fixed by sending the `anthropic-beta` header, or `query_too_large`, fixed with a shorter range.